Tessera AI includes a capability it calls agentic process mining. According to the company's Claude Marketplace listing, this feature shows where a company's processes break and then proposes the redesign, "not just a report." Tessera, whose enterprise transformation platform is powered by Claude, lists it under the heading "Know what to change," as the step that tells a customer which processes need rework.